**Q: A teammate kicked off a cloud session moments ago, and fetching its messages through the Compliance API returns `Remote session not found.` Was it deleted already?**

Deletion is only one possibility. For remote sessions, which run in the cloud, this endpoint returns a 404 `not_found_error` in three cases:

```text
GET /v1/compliance/apps/sessions/remote/{session_id}/messages
```

- The `cse_...` session does not exist or has been deleted.
- The session belongs to an organization your key cannot read.
- The session's `status` is still `pending`.

The third case is worth checking first for a new session. A pending session has no transcript yet, so the messages endpoint answers 404 until the session starts. Look up its `status` with `GET /v1/compliance/apps/sessions/remote`.